Activity aggregated per RBAC (role-based access control) group needs a label saying which group each row describes. When a Claude Enterprise organization sends `group_by[]=rbac_group_id` to the Claude API's List User Activity endpoint, `GET /v1/organizations/analytics/users` (scope `read:analytics`), the rows carry a tagged identifier beginning `rbac_group_`. Its spelling matches the one used by the spend-limits API. Requests without that grouping never receive it. The field holding this identifier is named `rbac_group_id`.